`AnthropicSelfHostedEnvironmentAccess` lists six IAM actions for Claude Platform on AWS: `GetEnvironment`, `ProcessEnvironmentWork`, `GetSession`, `UpdateSession`, `GetSkill` and `CallWithBearerToken`. No narrower managed policy is enough to run a self-hosted sandbox worker. The place to attach it is the principal that the environment worker authenticates as. The policy names its actions individually and contains no `Get*` or `List*` wildcard.